Rafael, who administers tooling at an engineering consultancy, asks an uncomfortable question: if another company also runs Claude Code sessions on its own machines and gets tokens signed by Anthropic, what stops one of those tokens from opening his internal API?

The audience check does. In Claude Code self-hosted environments (public beta on Team and Enterprise plans), the session token in `CLAUDE_CODE_SESSION_ACCESS_TOKEN` has an `aud` claim, which is an array. Rafael's service must reject the token unless that array contains his environment ID. This check ties the token to his environment and turns away tokens issued to other organizations.

The environment ID has the form `ccpool_...`. Rafael can find it in the environment's detail dialog on the **Cloud environments** admin page (claude.ai/admin-settings/cloud-environments), or read it from the `ccr:pool_id` claim in any of that environment's session tokens.